Step 1 of the `code-migration` skill (Claude Code Migration Kit) creates the map and the rules, and it runs once feasibility and the judge are signed off. Claude adapts a `scripts/depmap_*` script for the source ecosystem using `prompts/01`, copies `templates/RULEBOOK.md` to `migration/RULEBOOK.md` and drafts it with the human, then runs `prompts/02` for the gap inventory. Each ends at its own gate. Policy decisions in the rulebook are the human's, while Claude surveys the codebase for the facts.